**Mods and `prompt.submit` in Claude Code 2.1.318**

Content that a mod attaches at `prompt.submit` stays in the user's turn as of Claude Code 2.1.318, rather than going out as a system message. The same release made another change for mods: when Claude Code asks whether to turn on the mods it writes during a session, it now keeps a record of the answer the user gives.